# Choosing a way between the Claude Code chat panel and the CLI

Claude Code has two faces in VS Code: the chat panel of the VS Code extension, and the command-line interface (CLI) that runs in a terminal. Which route to take depends on where you are and where you want to end up.

**You began in the chat panel and want to carry on in a terminal.** Go to the folder where the conversation was started, run the command below, and select the conversation:

```bash
claude --resume
```

**You prefer the CLI every time you click the Claude icon in the editor.** Use terminal mode. Search VS Code's settings for `claudeCode.useTerminal` and check the **Use Terminal** box. From then on, the icon opens the CLI in place of the chat panel. Terminal mode requires the standalone CLI, so install that first.

**You are outside VS Code, in a script or alias, and want a Claude Code tab.** Open the URL `vscode://anthropic.claude-code/open`. The focused VS Code window receives the tab, and if VS Code isn't running, it is launched beforehand.

**You want that tab to resume a particular session.** Give the URL its optional `session` query parameter, set to the session's ID:

```text
vscode://anthropic.claude-code/open?session=<session-id>
```

The session has to come from the folder that is open in VS Code. When it can't be found, a fresh conversation starts, so check which folder is open before relying on this route.